**Imported my export, but Claude seems to ignore my project instructions. Also, where did the project files go?**

In Claude Desktop on third-party (3P), project instructions that arrive through an export file from another device aren't active immediately. After you confirm that the file is your own, Claude uses those instructions only once you accept them. That differs from imported memory, which Claude uses right away.

As for the files, the import copies them into a new folder for each project, so look for a fresh folder per project on the new device. If you didn't confirm ownership, only the sessions came over, with the projects and attached files that they use.